Viktor, a design engineer, already knows his company's palette and type scale to the pixel. He would rather type the values himself than have Claude infer them from old decks.

Claude Desktop on third-party (3P) accepts a handwritten design system, the folder of brand files that Claude uses for designs and slide decks, as an alternative to the **draft-design-system** skill. Viktor writes three files: a `README.md`, a `tokens.json`, and a `tokens.css`.

Three rules apply to `tokens.json`. He keeps the documented structure, with `version` followed by `color`, `type`, `spacing`, and `radius`. He uses each name only once. He writes colors as hex, `rgb()`, `hsl()`, or `oklch()`, as in this entry:

```json
{ "name": "ink", "value": "#1f2933", "usage": "Text on surface." }
```

On 6.6395.0 or later, a folder added in Settings can omit `tokens.css`, though a plugin can't.